**Two Opus models back up every listed Fable model**

`claude-opus-5` and `claude-opus-4-8` can take over a request declined by Claude Fable 5, Claude Fable 5.1 or Claude Fable 5.2 on Claude Platform. For Claude Fable 5 and Claude Fable 5.1, those two IDs are the complete set. A request made to Claude Fable 5.2 has a third choice, `claude-fable-5-1`. These sets are the permitted fallback models, and they limit what a `fallbacks` list may contain and where fallback credit may be redeemed.